During an integration test, a backend engineer at a logistics firm notices that his client sometimes sends text that is cut off before the final brace. The server cannot read the text at all, and he has been replying with a generic failure string of his own invention.

The Model Context Protocol (MCP) specification, version 2026-07-28, already has an error for unreadable input: `ParseError`, with JSON-RPC code -32700. A server returns it when the JSON it received is invalid and the text of the message cannot be parsed. His server should answer with an error object like this:

```json
{
  "code": -32700,
  "message": "Parse error: Invalid JSON"
}
```

A message that parses but breaks the JSON-RPC 2.0 request structure is a different case, covered by `InvalidRequestError` with code -32600.